**Q: One of our services has no alert rules at all yet. Does the claude-tag-oncall setup help with that, and does it offer anything else before it wraps up?**

It helps with both. When the setup skill, `oncall-init`, meets a service with no alert rules, it proposes a starter alert set, and every threshold in that set is marked "(proposed)". At the close of setup it makes two offers. One is scheduled routines. The other is mining your team's resolved incidents into playbooks that carry hit and miss counts. That mining is opt-in and sits behind a consent question, so it happens only if you agree to it.